**Anthropic's use case form for a Claude apps gateway Bedrock upstream**

Anthropic's use case form is a one-time submission and the remaining account-level gate on model access when the Claude apps gateway sends inference through Amazon Bedrock. In commercial regions, Bedrock enables model access by default. If no one in your AWS account has submitted the form, open the Amazon Bedrock console, select an Anthropic model from the Model catalog, and complete it there.